Analysts at a retail company say that some tasks in Claude Desktop on third-party (3P) seem to wander through many steps, and a site reliability engineer has been asking them for screenshots to reconstruct what happened. He would rather see each call to the model and each tool run as separate items in the observability system that he already operates.

Traces fit this need. They are part of the OpenTelemetry export that Claude Desktop on 3P sends to an organization's own collector, and they provide spans for model requests and for tool executions. Traces are in beta. The engineer first sets up the export to his collector, since that connection is off until someone configures it, and then reads the spans there. The export runs independently of the telemetry that the app sends to Anthropic.